The message flow for images with Claude is the same as the flow for text-only conversations. An application's server sends a user message that contains both image blocks, which carry pictures, and text blocks, which carry the words. Claude then answers with a text message analyzing the image. In the illustration from the Claude Academy course on Claude with Google Cloud's Vertex AI, that reply begins "I see a tall tree".